A developer at a social media marketing agency built a tool that turns a topic into a video script with Claude. Testers report that the "surfing" script reads like a lecture and the "programming" script is all hype. Both came from the same prompt.

That shared prompt is the cause. One generic prompt used for very different requests produces mediocre results that don't match the content's natural style. "Programming" calls for an educational script with clear definitions, examples and structured explanations. "Surfing" calls for an entertainment-focused script with engaging hooks and trendy language, not technical definitions.

A routing workflow fixes the mismatch. In this pattern, the application categorizes the topic first and then sends it to a prompt written for that category. The programming topic gets the educational prompt, and the surfing topic gets the entertainment prompt.